Sven, a school principal, built a profile of his writing style in Claude Cowork last week. The parent emails Claude drafts are close, yet he keeps deleting the same stiff phrase, thinking "I wouldn't say it like that," and sending the message without telling Claude.

His profile lives in /my-voice, the skill he created to record how he writes. The first version is a snapshot, and his voice keeps moving, so corrections have to be fed back. After editing a draft, Sven has two options. He can tell Claude to add the rule to /my-voice, or he can say "remember that" in the moment, and Claude writes it into the skill's memory.

Done each time he edits a draft, this tightens the profile over a few weeks until drafts barely need editing.